The cash-flow-snapshot skill in Anthropic's Small Business plugin gives Claude a rule for finding untagged fixed costs. Accounts payable (AP) entries that appear in 3 or more consecutive months, with the same vendor and a similar amount (±10%), are treated as recurring fixed costs in the forecast. Claude is also told to surface the list to the user with this question: "I'm treating these as fixed monthly costs — does that look right?"